Sending a parcel abroad and sending one within a country are both covered by a plugin for Claude that buys and prints international and domestic shipping labels, with customs declarations. The same plugin shows live rates for comparison, so the user can choose whichever option is cheapest or best. The Claude marketplace lists it under the name Shippo.